Staffing choices and roadmap priorities share a trait with picking grants to apply for: several variables matter, and ordering the options by a single column never settles the question. For any decision of that kind, a person can describe the competing factors to Claude on Claude.ai and get every dimension in view together. The approach is the same one used for grant funders, asking Claude in chat for a tradeoff chart.